# A Mentoring Conversation on Automatic and Explicit Cache Breakpoints

*Two engineers discuss a Claude API agent that reviews contracts, one conversation per document.*

**Junior:** I switched on top-level automatic prompt caching. Is that enough?

**Senior:** Starting there was the right priority. In Anthropic's measurements caching beat every other cost lever on each model and benchmark, and agent loops that hit the cache often cost several-fold less. How many conversations do you run?

**Junior:** Hundreds, all independent, all opening with the same review guidelines.

**Senior:** Then you are leaving savings behind. Automatic caching spreads its cost across the turns of one conversation only. To share the guidelines across conversations, put an explicit `cache_control` breakpoint at the end of that static prefix. Anthropic's cookbook did this for a queue of independent tasks and cost per task dropped by roughly half.

**Junior:** So I remove automatic caching?

**Senior:** Keep it. For agent loops the sturdy arrangement uses both: one explicit breakpoint on the fixed prefix, and automatic caching for the tail that grows each turn. Automatic caching by itself is not always harmless, because in some cases it is purely a surcharge.

**Junior:** When else would I place breakpoints by hand?

**Senior:** When layers of the prefix change at different rates, such as stable guidelines followed by reference material that gets refreshed more often.

**Junior:** Our triage step has a tiny prompt. Will a breakpoint work there?

**Senior:** Only if the prefix reaches the minimum cacheable length, and that minimum is set per model. Check it again whenever you change models, since a short prompt may stop caching or may start.